If a Team member can't share a Claude chat in which a task ran code or worked with files in the cloud, one enabled sharing setting may not be enough. Once a chat in the unified chat and Cowork experience has used its cloud environment, sharing needs two permissions at the same time. An owner should confirm under Organization settings > Data and privacy that Share chats is on and that Share cloud sessions is on as well.